**What does "the work item carried no sessions token" mean?**

*I'm new to Claude Managed Agents and just attached a memory store to a session in my self-hosted environment. The work item fails and my Go worker gives `ErrSessionMemoryNoToken`. What token is it talking about?*

It means the per-session `secret`, which has to arrive with the work item when a session has memory stores attached and the worker's memory support is enabled. `ErrSessionMemoryNoToken` is the Go name for the log line `the work item carried no sessions token`, and both say the `secret` never reached the worker. There are two causes. Either memory on self-hosted isn't enabled for your organization, or the script that spawns your sandbox didn't forward the secret. The worker fails the item instead of running without memory.